**Seating preferences reset after every release**

A wedding-planning app runs an agent on Claude Managed Agents that writes couples' seating wishes into a document as it chats with them. The developer declared that document in Terraform with some placeholder text. After a release day, the wishes were gone and the placeholder was back.

Two writers share the document. Agents edit memory documents during sessions, and an `anthropic_beta_memory` resource in the Anthropic Terraform provider whose configuration also manages `content` can overwrite what the agent wrote.

When the agent owns a document, tell Terraform to ignore changes to its text:

```hcl
resource "anthropic_beta_memory" "seating_wishes" {
  # existing arguments stay as they are

  lifecycle {
    ignore_changes = [content]
  }
}
```

Add the same `lifecycle` block to each `anthropic_beta_memory` resource whose document the agent maintains.